**I run the MCP Inspector with Docker Compose. What's the right way to hand it the passphrase for its encrypted secrets file?**

Put the passphrase in a file and set `MCP_INSPECTOR_SECRET_KEY_FILE` to that file's path. This is the preferred way to supply the passphrase that encrypts the MCP Inspector's file secret store, and it is what Docker and Compose secrets are for.

```bash
MCP_INSPECTOR_SECRET_KEY_FILE=/path/to/passphrase mcp-inspector --web
```

Trailing line breaks are removed, so a final newline in the file does not become part of the passphrase. Make sure that the file is really there: if it is missing, unreadable or empty, the store refuses to read or write. Do not also set a non-blank `MCP_INSPECTOR_SECRET_KEY`, since supplying both key variables is an error.